**Q: Does it matter what I put in `session_thread_id` when sending `user.interrupt` to a Claude Managed Agents session that has workflow runs open?**

Yes, it decides whether anything stops at all. A thread is one agent's isolated event stream inside the session. In Claude Managed Agents (beta), the cases are:

- **No `session_thread_id`:** the agent's current turn stops.
- **The primary thread's ID:** the same result, and the turn stops.
- **The ID of a thread belonging to a dynamic workflow run:** nothing stops.

None of the three ends a run. After the first two, the session's runs might pause or might keep running. If your goal is to end the runs themselves, send a `user.message` asking the agent to stop them, because no client event ends a run directly.